# Questions and answers: what `oauth_exchange` sends and reads in self-hosted Claude Managed Agents

A self-hosted Claude Managed Agents server with `inference.provider: gateway` and `inference.credentials.supplier: oauth_exchange` obtains short-lived tokens for its model gateway. It asks an HTTP callback for a signed assertion and can exchange that assertion at an OAuth token endpoint.

**Can the callback learn something about the session?**
Yes. Name the session metadata keys in `inference.credentials.assertion.forward_metadata`, and their values reach the callback as `session.metadata` in the request body.

**Are those values trustworthy?**
They contain whatever the API caller wrote. Verify them against records that you keep.

**How does the server ask for particular scopes?**
Put them in `inference.credentials.exchange.scope`, with spaces between them.

**What if the token endpoint wants a multipart body?**
Change `inference.credentials.exchange.encoding` from its default, `form`, to `multipart`.

**Can the exchange request carry additional parameters or headers?**
`inference.credentials.exchange.params` maps parameter names to values and holds at most 16. `inference.credentials.exchange.headers` maps header names to values, each of which needs quotes. Neither map has an environment variable, so both belong in the YAML settings file.

**Which lifetime counts when the response and the token disagree?**
That depends on `inference.credentials.exchange.expiry`. Under the default, `expires_in`, the server compares the `expires_in` field of the response with the `exp` claim of the token and honors the earlier one. Suppose the response says 300 seconds while `exp` lies 600 seconds away: the lifetime is 300 seconds. Under `jwt_exp`, only the `exp` claim matters, so the same token counts as valid for 600 seconds.